**Can my script pull one string out of a failed `ant` call, without quotes around it?**

Yes, on a recent enough version. The Anthropic CLI (`ant`) has two global flags for error responses. `--transform-error` applies a GJSON path to the error, the way `--transform` does for other responses, and `--format-error` chooses the error's output format, the way `--format` does.

```sh
ant beta:agents retrieve --agent-id agent_01... --format json --format-error yaml
```

For your case, select the field with `--transform-error` and add `-r` (`--raw-output`). In `ant` 2.7.0 or later, `-r` also unquotes a string picked with `--transform-error`, so confirm that the machine running the script has at least that version.